**Q: Do service tiers work with every Claude model, or is there a list?**

There's a list. Service tiers, including Priority Tier for prioritized request handling, are limited to select models. On the Claude API, the Messages API supports them for these seven:

- Claude Fable 5 (`claude-fable-5`)
- Claude Opus 4.8 (`claude-opus-4-8`)
- Claude Opus 4.7 (`claude-opus-4-7`)
- Claude Opus 4.6 (`claude-opus-4-6`)
- Claude Opus 4.5 (`claude-opus-4-5-20251101`)
- Claude Sonnet 4.6 (`claude-sonnet-4-6`)
- Claude Haiku 4.5 (`claude-haiku-4-5-20251001`)

Choosing a model from this list doesn't by itself get you Priority Tier. That also takes a Priority Tier commitment, which covers a specific model version and can no longer be purchased.